Ten, fifteen and twelve minutes are the allotments for the first three parts of a workshop in which nobody writes code by hand. Each part opens with a single prompt pasted into Claude Code: "get the agent online" for Part 1, "give it a team of investigators" for Part 2 and "give it memory" for Part 3. Claude Code produces the implementation, after which the participant converses with the new agent. This is the working method of Anthropic's Ship Your First Managed Agent workshop.